`text/html;profile=mcp-app` is the initial content type of MCP Apps, the Model Context Protocol extension through which servers deliver interactive user interfaces to hosts. The initial specification in SEP-1865 (created 2025-11-21) focuses on HTML resources carrying this type, and it keeps the design extensible so that future extensions can add other formats. Protocol changes made after the SEP was finalized are not reflected in it.